Grace operates an MCP server that tells clients when a shared configuration resource changes. She is reading the proposal that removes sessions to learn how long such a watch will last once sessions are gone.

SEP-2567, the Model Context Protocol proposal created on 2026-03-11, will not answer that. It notes that in session-based MCP a resource subscription's lifetime was tied to the session's lifetime. It also notes that SEP-2575 introduces `messages/listen` as the channel for delivering server-to-client notifications. SEP-2567 does not re-examine subscription lifetime under that model, because it treats subscriptions as handled by other SEPs and concentrates on application state and mutable list endpoints. Grace should read SEP-2575 for the notification channel and the current MCP specification and its changelog for authoritative requirements.